`/simplify` is a bundled skill that ships with every Claude Code install; a skill is a packaged set of instructions for a specific workflow, invoked with `/` like a built-in command. It reviews your recently changed files for reuse, quality and efficiency issues. It does not stop at the review, because it then applies fixes for what it found.